Following a reorganization, a developer at a news publisher wants to relabel the connection between Anthropic and her team's private MCP servers. She assumes that editing the label in Terraform is a cosmetic change.

It is not. On `anthropic_beta_tunnel`, the Anthropic Terraform provider's resource for an MCP tunnel, the label is `display_name`, an optional human-readable name of 1-255 characters that cannot be updated in place. Changing it destroys and re-creates the resource. The new tunnel has a new `id`, a new `domain` and a new token, and it has no certificates, so it refuses MCP traffic until it gets one (`anthropic_beta_tunnel_certificate`).

By default she will be stopped before this happens, because `deletion_protection` defaults to `true` and refuses a replacement. If the rename is worth those consequences, she sets `deletion_protection` to `false`, applies that change first, and then edits `display_name`.